BioRender appears as a plugin in the Claude Marketplace on claude.com, at the address https://claude.com/marketplace/plugins/biorender. Its listing describes it in one line: "BioRender MCP server for creating and accessing scientific illustrations." MCP stands for Model Context Protocol, and the description names two uses for the server, which are creating scientific illustrations and accessing them. The BioRender listing includes an "Add to Claude" link.